Midway through an explanation, a coding-help forum bot on `claude-opus-5-5` receives a refusal. The developer would like another model to pick up from the text already written.

With fallback credit (beta on the Claude API, header `fallback-credit-2026-07-01`), the first retry to try is a continuation. Append an `assistant` message made from the refusal's content blocks to the original messages. Remove `tool_use` blocks, and strip trailing whitespace from the final block if it is text. Send the result with the refusal's credit token, which bills the retry at cache read prices. In Python:

```python
def continuation(content):
    blocks = [block for block in content if block.type != "tool_use"]
    if blocks and blocks[-1].type == "text":
        blocks[-1] = blocks[-1].model_copy(update={"text": blocks[-1].text.rstrip()})
    return {"role": "assistant", "content": blocks}

retry_messages = [*messages, continuation(response.content)]
```

Pass `retry_messages` as `messages` and the token as `fallback_credit_token`. Skip this attempt if `stop_details.fallback_has_prefill_claim` is `false`.